**New here. Are inputs and outputs for Claude Managed Agents handled by two different APIs?**

Both go through one namespace in the Python SDK, `client.beta.files`, with different methods for each direction.

Going in, `client.beta.files.upload` sends your file, and the session mounts it when you name the file's ID in the `resources` argument of `client.beta.sessions.create`.

Coming out, the agent writes to `/mnt/session/outputs/`. You call `client.beta.files.list` with `scope_id=session.id` and `betas=["managed-agents-2026-04-01"]` to see that session's files, then `client.beta.files.download` with a file's ID to fetch it.

The two directions overlap in one place: the scoped list also contains the inputs you mounted, so skip any entry whose `downloadable` field is false.